**Q: Just checking: the Small Business plugin won't restyle anything in my brand colors until I say yes, right?**

Right. The instruction in the smb-onboard skill of Anthropic's Small Business plugin is "Apply only on a yes." Claude is told to report the colors and font it found on the owner's website in the same message as the business summary. Only if the owner confirms does it wire them into the tokens, the style values, of the welcome artifact, as defined in `shared/artifact-style.md`. Once applied, the brand colors feed that welcome artifact and every artifact that comes after it.